Hoping to shrink the bill, a developer at a shopping-mall operator spends an afternoon asking Claude for shorter sublease summaries. The agreements run about 300,000 characters each, and it's fair to ask which side of the request drives the spending.

Anthropic's estimate for 1,000 such agreements on the Claude API points to the input. Each agreement takes 108,000 input tokens on either Claude Opus 5.5 or Claude Haiku 5.5. Output per summary, with thinking included, is far smaller: 6,200 tokens on Opus 5.5 and 3,100 on Haiku 5.5.

In dollars, input accounts for $432.00 of the $556.00 USD total on Opus 5.5 and $54.00 of the $61.75 USD total on Haiku 5.5, at Haiku's prices for prompts over 100,000 tokens. Output is the remaining $124.00 and $7.75. Output length varies by document and run, so actual figures may differ.